Claude Code's own ripgrep, along with most of the git commands that Claude Code runs internally, changed in version 2.1.323 (November 12, 2026) to run without most of Claude Code's sign-in tokens and API keys. The release noted one consequence: a credential helper or hook that runs under one of those git commands no longer finds those credentials. The change covered most internal git commands and most of the credentials, not all of either.